A startup founder who still does her own selling has a call in an hour. She has read up on the person but does not know where his company stands or how to open the conversation.

The last two parts of the profile from the contact-research skill in the Common Room plugin (anthropics/knowledge-work-plugins) are written for those needs:

```
**Account Context**
[1–2 sentences on their company's status]

**Conversation Starters**
[2–3 specific, signal-backed openers]
```

Account Context is one or two sentences on the status of the contact's company. Conversation Starters closes the profile with two or three specific openers, each backed by a signal. The skill points Claude to hooks such as the person's own recent activity, a page visit that signals evaluation, a job change or company news. It also tells Claude not to write openers from sparse data.